**My repository isn't in the list when I add one to PR Steward**

*I'm on the Claude Ship page setting up PR Steward. I click Add, and the repo that I care about most just isn't offered. I've set up plenty of GitHub integrations before, so what's the missing piece here?*

The Claude GitHub App has to be installed on your GitHub organization with that repository included. To fix it:

1. Open **Organization settings > Git providers** at https://claude.ai/admin-settings/source-control.
2. Install the Claude GitHub App (https://github.com/apps/claude) on your GitHub organization.
3. Include the repository that was missing.

After that, go back to the **Claude Ship** page at https://claude.ai/admin-settings/claude-ship and click **Add** again to continue setting up PR Steward.